# Worked Example: Starting a Claude Summarization Prompt from Nothing

A developer wants Claude to summarize support tickets. She has a folder of sample tickets but has written no prompt, and she wants to know how to begin.

**Checking readiness.** Anthropic's prompt engineering guide for Claude presumes clearly defined success criteria for the use case, some means of testing against them empirically, and a first draft prompt to improve. She has none yet, so she writes down what a good summary must contain and builds a set of test tickets to check outputs against those requirements.

**Getting a draft.** Rather than face a blank page, she opens the Claude Cookbook's metaprompt recipe in Google Colab. It is a notebook for generating prompts, found at `misc/metaprompt.ipynb` in the GitHub repository `anthropics/claude-cookbooks`. It gives her a first draft, which completes the three prerequisites.

**Improving the draft.** She runs her tests and notes which criteria fail. For those that depend on the prompt, she considers the prompting techniques for Claude: clarity, examples, XML structuring, role prompting, thinking, and prompt chaining. All are covered in the Claude docs page "Prompting best practices." She tries one change, then reruns the tests.

**Handling a different kind of miss.** Her criteria also include a response-time target and a cost target, and the application misses both. She adds a comparison of models to her plan, since latency and cost can sometimes be improved more easily by choosing a different model than by further prompt edits.